**Q: Suppose I bring a really detailed protocol design question to an MCP Financial Services Interest Group call. Will we work through it there, or does it go somewhere else?**

You can raise it, and the detailed work will likely be pointed elsewhere. Discussion at meetings of the Financial Services Interest Group (FSIG) in the Model Context Protocol (MCP) community is free-flowing, and the group's Facilitators help route detailed technical work to MCP Working Groups (WGs). This matches how FSIG operates generally: it first looks at how existing MCP primitives and publicly shareable industry patterns address a problem, then brings any unresolved protocol gap to the appropriate WG. As one example, FSIG brings use cases involving the observation of tool calls to the Interceptors WG.